**Order of work in CodeRabbit's orchestration layer on Claude**

CodeRabbit built an orchestration layer on Claude to deal with misalignment between what a developer intends and what an agent produces. Its guiding idea is to move the hard decisions upstream: planning comes first, and execution comes afterward. Two kinds of agent are involved. The planning agent prepares plans, and coding agents carry out the work. The sequence runs as follows.

1. **A vague requirement arrives.** The layer exists to turn requirements of this kind into plans that are structured and reviewable.
2. **The planning agent decomposes the issue.** It breaks the issue down and produces a structured plan from it.
3. **The planning agent validates the plan.** This check happens before anything passes to a coding agent.
4. **The plan is handed off.** Coding agents receive the plan only after validation.
5. **Coding agents start executing.** By this stage the vague requirement has already become a structured plan that can be reviewed.

The order is the defining feature of the design. Decomposition and validation both belong to the planning agent, and both come before the handoff, which places the hard decisions ahead of the coding agents' work.

This system is presented in the webinar "Plan First, Ship Faster: How CodeRabbit Built Agent Orchestration on Claude." The webinar lists the planning agent's method among the things viewers will learn. It also offers a practical framework that builders can use to bring orchestration patterns into agent workflows of their own.